# Briefing: Cloud Access, Plugins and Certification for Claude

**Purpose.** This briefing covers three items from Anthropic's Claude partners page (claude.com/partners): where companies access Claude models, how Claude connects to a user's systems, and where people go to get certified.

**Access through cloud partners.** Anthropic names AWS, Google Cloud, and Microsoft as its cloud partners for Claude. In Anthropic's words, "Many of the world's leading companies access frontier Claude models on AWS, Google Cloud, and Microsoft." The statement about leading companies is Anthropic's own claim.

**Connection through plugins.** The Model Context Protocol (MCP) is the protocol that powers Claude's plugins. Anthropic says that these plugins let Claude work with a user's tools, databases, and applications, and that Claude can give more relevant responses. Users pick from a variety of plugins.

**Certification through Anthropic Academy.** Anyone who wants to get Claude certified is directed to Anthropic Academy.

**Summary by question.**
- Which cloud platforms offer frontier Claude models? AWS, Google Cloud, and Microsoft do.
- What lets Claude work with tools, databases, and applications? Plugins powered by MCP do.
- Where does a person go to become Claude certified? Anthropic Academy is the destination.

The three items deal with separate matters: cloud partners concern access to the models, plugins concern what Claude can work with, and Anthropic Academy concerns certification.